**`COPY prompts/ ./prompts/` in the demo's Dockerfile**

The Dockerfile of Anthropic's archived Long-Horizon Coding Agent Demo contains this line:

```dockerfile
COPY prompts/ ./prompts/
```

It bakes the agent's prompts into the Docker image. As a result, any prompt change requires rebuilding the image and pushing it. Merging the change to `main` on its own does nothing. The onboarding guide refers developers to the Deploying Changes table in `CLAUDE.md` for which changes need a rebuild and which do not.